"Build for rebuilding" is Rule 4 of the five operating principles in "The Claude Code guide for startups," written by Michael Segner and dated August 20, 2026. The rule holds that model capability keeps shifting underneath the featured startups, so they treat very little as permanent. According to the guide, these companies discarded groundbreaking features and critical scaffolding the minute those became sunk costs. It also reports that many of them saw this constant rebuilding as part of their competitive advantage.